**Q: Leadership won't open a 25-row spreadsheet. Can Claude condense my task tracker into something short for them?**

It can. After Claude has created the task tracker in Claude.ai, ask it to generate an executive summary from that data as a one-page status report. State which items leadership should see, for example:

```
Using the task tracker data, create a one-page status report for leadership. Include: overall progress percentage, number of blockers, which workstreams are at risk, and top 3 items that need executive attention.
```

The report draws on the tracker Claude already consolidated from your connected tools, which makes this follow-up a practical way to produce a weekly status report.